**Measuring volatility risk in an LSEG carry analysis**

Three numbers describe the volatility risk of an FX carry trade in the LSEG Financial Analytics Plugin. The first is at-the-money (ATM) vol, read at the target tenor, and the other two are the 25-delta risk reversal and the 25-delta butterfly. All of them are taken from a call to `fx_vol_surface` for the currency pair. Claude makes that call in step 5, "Assess Volatility Risk", of the `/analyze-fx-carry` command.